Anyone checking HIPAA eligibility feature by feature gets the same answer across Claude Managed Agents (beta): not eligible. The rule is set for the product as a whole and reaches every sub-feature, so outcomes, the rubric-graded iteration loop for sessions, are included. HIPAA differs here from zero data retention (ZDR). The ZDR status of outcomes lists an exception for self-hosted Managed Agents under Legacy ZDR, while the HIPAA status lists no exception.